# Choosing a delivery mode for an MCP Events subscription

MCP Events, a Beta extension to MCP, offers three ways to receive upstream events: poll (`events/poll`), push (`events/stream`) and webhook (`events/subscribe`). Work through these questions in order.

**Which modes does the event type offer?** Call `events/list` and read the `delivery` list of the event type. The choice is limited to the modes named there, and none of the three is mandatory for a server. While reading the event type, validate the planned subscription arguments against its `inputSchema`.

**Does arrival order matter?**

| Mode | Ordering within a subscription |
| - | - |
| Poll | In order |
| Push | In order |
| Webhook | Best-effort; `timestamp` orders the events |

A client that wants to process events exactly as they arrive is better served by poll or push. A webhook client relies on `timestamp` to establish the sequence.

**Can the client host a suitable callback?** Webhook mode suits remote servers and clients that can't hold a connection, but it has requirements. The callback URL must use `https`. The server verifies the endpoint before its first delivery, and it validates the destination IP to prevent SSRF. Each delivery is signed with a Standard Webhooks HMAC signature.

**Who remembers the subscription?** In every mode the client does. The list of subscriptions belongs to the client, and the server has no method that returns it. The client can rebuild the server-side state whenever it needs to, so record each subscription on the client side whichever mode is chosen.

SDKs typically prefer webhook when the client has a callback endpoint, then push, then poll, and a client can override that per subscription.